Every time a construction project coordinator asks an AI tool for help, she first pastes in the project name, who is responsible for each piece and when it is due. She would like an assistant that starts with that context. monday's listing in the Claude Marketplace speaks to this problem. It says that monday's agents use Claude models and "work right where your work lives, so they already know your projects, owners, and deadlines." The reasoning is about location: the agents operate in the same workspace that holds the work, so by the listing's account the background she keeps retyping is already known to them. The listing does not name a particular Claude model version.